**Q: I'm new to setting up the On-Call Kit. Suppose a page goes unanswered, it escalates, and the escalation is ignored too. Then what?**

Your team decides that ahead of time. The `ONCALL.md` policy template in Anthropic's On-Call Kit has a slot called the terminal step, which applies when the single escalation also goes unacknowledged. It offers three options:

1. Repeat-page via the pager's escalation policy.
2. Post to a wider channel.
3. Accept an "unattended until morning" posture.

Whichever one goes in the slot, the template records that "the team chose deliberately". The step matters because the policy permits one escalation only and never a loop, so something has to define where the ladder ends.